Priya is building a Linux bot that sits in online tutoring sessions. She wants the logic that reacts to small messages from other participants kept in one method, away from the sending and receiving code.

The Zoom plugin in anthropics/knowledge-work-plugins (`partner-built/zoom-plugin`) shows this split in its Linux Video SDK example for the command channel, which carries custom data between participants in one session. `BotDelegate` derives from `IZoomVideoSDKDelegate`, and its constructor creates a `CommandHandler`, the example's helper class for sending and receiving. It then registers a lambda through `SetMessageHandler`:

```cpp
BotDelegate(IZoomVideoSDK* sdk) {
    m_cmdHandler = new CommandHandler(sdk);

    m_cmdHandler->SetMessageHandler([this](IZoomVideoSDKUser* sender,
                                            const std::string& cmd) {
        HandleCommand(sender, cmd);
    });
}
```

The lambda passes each sender and command string to `HandleCommand`, a private method of `BotDelegate`. Priya's tutoring logic goes in that method.